"Who is this thing acting as when it runs?" Priya, a cloud administrator at a furniture retailer, asks the question while reading a colleague's agent configuration. The colleague never chose anything for that setting.

The setting is the execution identity. In the beta Claude Managed Agents API, it is the execution principal for runs of an agent, meaning the identity under which those runs execute. The parameter type is `BetaManagedAgentsExecutionIdentityParams`, and it offers two choices: `service_account` and `aws_role`. The default is `service_account`, which answers Priya's question about a configuration where nothing was picked.

Each choice has its own parameter type. `BetaManagedAgentsServiceAccountExecutionIdentityParams` covers the service account, and `BetaManagedAgentsAWSRoleExecutionIdentityParams` covers the AWS role. If Priya wants runs to use an AWS role, she has to select `aws_role` explicitly.